**Q: If a model's earlier reasoning gets dropped between calls on self-hosted Claude Managed Agents, I'd see an error somewhere, right?**

No, that loss is silent. The server preserves reasoning by sending a model's earlier thinking back with each call. The setting `inference.thinking_binding` (`CMA_INFERENCE__THINKING_BINDING`) determines whether those calls include the `thinking.block_binding` field and the `thinking-binding-controls-2026-08-01` beta. Where the setting is off or unavailable, models that omit thinking text by default lose their earlier reasoning, and no error is raised.

Check your configuration instead of waiting for a failure. The setting is available with `anthropic`, with `bedrock`, and with `gateway` when the gateway's format is `anthropic-messages`. It isn't available with `vertex`, `foundry`, or other gateway formats. The default is `true`, except with `gateway`, where it is `false`.